Claude Opus 5 is the model that Claude Tag, the Claude app that people mention as `@Claude` in Slack, uses for the checks it runs on tasks involving personal connectors. Personal connectors are the ones a person sets up and authenticates on their own claude.ai account and then allows Claude to use for their own tasks in a channel. Because of those checks, Claude Opus 5 must be turned on for the Claude organization before such a task can run. The requirement holds whichever model the Slack thread itself runs on.